The Python method `client.beta.sessions.events.send` delivers a task to a Claude Managed Agents (beta) session that has already been created. Its first argument is the session ID, and its `events` argument is a list. In a `user.message` event, `content` is itself a list, here holding one `text` block. On Amazon Bedrock, most Managed Agents session samples need changes.

```python
client.beta.sessions.events.send(
    session.id,
    events=[
        {
            "type": "user.message",
            "content": [
                {"type": "text", "text": "List the files in the working directory."}
            ],
        },
    ],
)
```